# Worked example: two GKE clusters reach 1.37.2-gke.1325000 mid-migration

Two teams run self-hosted Claude Managed Agents sandboxes with the `cma-sandboxes` chart. Both clusters arrive at GKE 1.37.2-gke.1325000, which removes the `v1alpha1` Agent Sandbox API, while their resource types still record `v1alpha1` as a stored version.

Both see the same failure. No session gets a sandbox or resumes one, the dispatcher logs `failed to convert object version` and `connection refused`, and `kubectl api-versions` keeps listing two versions. Each team confirms the cause:

```sh
kubectl get crd sandboxes.agents.x-k8s.io -o jsonpath='{.status.storedVersions}'
```

**Team A** had, on 1.36.3-gke.1767000, applied the empty patch (`--type=merge -p '{}'`) to every Agent Sandbox object, so all are stored as `v1beta1`. Its administrator runs this once for each of `sandboxes.agents.x-k8s.io`, `sandboxclaims.extensions.agents.x-k8s.io`, `sandboxtemplates.extensions.agents.x-k8s.io` and `sandboxwarmpools.extensions.agents.x-k8s.io`:

```sh
kubectl patch crd "$type" --subresource=status --type=merge -p '{"status":{"storedVersions":["v1beta1"]}}'
```

GKE attempts its update about once a minute. When `kubectl api-versions` prints only `v1beta1`, the update is done.

**Team B** did not patch every object. Some may still be stored as `v1alpha1`, and the same command could leave all objects of their type unreadable. Team B contacts Google Cloud support first.

A maintenance exclusion would have kept GKE from upgrading either cluster early. On 1.35, and on 1.36 from 1.36.3-gke.1767000, "no minor upgrades" suffices, so it would have covered Team A. An earlier 1.36 patch or a 1.37 cluster requires "no upgrades", which cannot run longer than 90 days.